An organization may want Claude's code sandbox limited to a chosen list of domains, cut off from the network, or turned off for everyone. On Claude Team and Enterprise plans, owners make all three decisions, using domain whitelisting, the network access settings and an organization-wide switch found in Organization settings > Capabilities. Connectors and artifacts can still send data even when sandbox network access is off. The feature these owner controls govern is code execution and file creation.